Accumulated `event_delta` text in Claude Managed Agents (beta) is a display aid and should never serve as the final copy of a reply. Previews are best-effort, and deltas can be shed under load. Joining the deltas for one `(event_id, index)` pair in arrival order is guaranteed to give a prefix of `content[index].text` in the buffered event, which may stop short of the full text. The buffered `agent.message`, emitted once the model request completes, is always the authoritative record.